With no credential configured, a program built on the Python or TypeScript SDK for the Claude API fails before any request is sent, and no HTTP status is returned. A request that does reach the API without an `x-api-key` or `Authorization` header is rejected, as is one whose key is badly formatted, revoked or deleted. That rejection is HTTP 401 with the type `authentication_error`.